A recipe-planning app has asked Claude to reason before answering for a year, using a fixed token allowance in every request. After its developer switches the model to a Claude 4.7 release, each call comes back with a 400 error.

The requests use extended thinking, the Claude Platform setting written as `thinking.type: "enabled"` together with `budget_tokens`. It is a legacy feature and is deprecated. Claude 4.7 and later models don't support it, and they refuse any request that includes it, which explains the 400.

Adaptive thinking is the recommended replacement. The developer deletes `budget_tokens`, changes the `thinking` type to `"adaptive"`, and chooses an effort level. Effort is the control over depth and cost on models that accept adaptive thinking.